**Order of steps for an uninstall on Enterprise Grid**

Grace administers one workspace among many at a retail chain on Slack Enterprise Grid. Her division is closing, and she plans to remove Claude from the workspace, expecting its stored conversations and notes to go too.

With Claude Tag, an uninstall alone may not achieve that here. The chain's Grid is connected to Claude, and an org-wide installation of the Claude app also includes her workspace. Under those two conditions, uninstalling might not delete the Claude-side data (such as session transcripts, memory, and routines), and Claude doesn't stop responding.

To have the data deleted, Grace asks a Slack Org Owner or Org Admin to remove the workspace from the org-wide installation before she uninstalls. An admin with the opposite goal, keeping the data, leaves the workspace's own installation in place.